The `user_profile_id` string names the user profile under which accessed or preserved content was created. It uses the tagged ID format `uprof_...` and appears on Access Transparency events, the Compliance API Activity Feed records of Anthropic's access to, or preservation of, an organization's content. The field is present only when the content was created under a user profile. For any other content, the event doesn't include it.